**Q: So I put a built-in tool in my subagent's `tools` field, Claude Code raised no error, and yet the subagent acts like the tool doesn't exist. Surely no error means it loaded?**

Silence doesn't confirm that. Claude Code subagents run in the background by default, and a background subagent keeps only a set list of built-in tools, such as `Read`, `Grep`, `Glob`, `Bash`, `Edit`, `Write`, `WebFetch`, and `WebSearch`, along with every MCP tool. Claude Code removes most built-in tools outside that list, whether the subagent inherited them or you named them in `tools`.

The removal reports an error only when it leaves the `tools` list resolving to nothing. With other tools still resolving, you get no message, so don't design a background subagent around built-in tools outside the keep-list.